A slide for Monday's review claims that a lab-equipment troubleshooting agent on Claude Opus 5.5 rarely loses its reasoning mid-conversation. A colleague asks how anyone knows that the counter can go up at all.

The question is fair. Preserved thinking invalidates a `thinking` block once the conversation before it is edited, but a low break count could also mean that the check never ran. The numbers deserve trust only after the API has reported one conversation broken on purpose. The `--self-test` flag of `drop_block_probe.py` does that:

```text
python3 shared/preserved-thinking-migration/drop_block_probe.py --self-test --model <the target model id> --yes
```

It mints a block, replays it honestly (expecting `input_transformations: []`), then replays it with the first user message edited (expecting a `thinking_dropped` entry). A missing drop, or a drop on the honest replay, means that measurement stops. The three requests are billed at normal rates, and the probe is first-party only.